The testing checklist for an Agent Skill, a package of instructions that Claude discovers and uses, has four items to verify before the Skill is shared. At least three evaluations should have been created. The Skill should have been tested with Haiku, Sonnet and Opus. It should also have been tested with real usage scenarios. Team feedback should be incorporated where that applies.